Credentials for the Claude Admin API's IP allowlist feature (beta) differ by organization type. A Claude Console organization uses Admin API credentials, and someone with an individual Console account has to set up an organization first. A Claude Enterprise organization uses an Enterprise Admin API key. The primary owner creates that key in claude.ai, inside the organization whose list is to be managed, and the key reaches only that organization's list.